**Tunnel OAuth configuration over split metadata: the deciding cases**

Tunnel OAuth configuration, which stores OAuth URLs on a Claude Enterprise connector, is the method to choose over split metadata for a tunneled MCP server in any of these cases:

- The authorization server adds its own issuer to the redirect after sign-in, as Keycloak does.
- Clients on your own network sign in by reading the authorization server's metadata or the MCP server's `/.well-known/oauth-protected-resource`.
- You can't edit both of those documents.
- You'd rather keep tunnel hostnames out of them.

Split metadata, which puts a tunnel hostname in the documents, is for when none applies.